**Q: So I figured I'd copy our code comments into CLAUDE.md and bulk it up with extra explanation before running the audit. More text can only help the claude-md-improver score, right?**

It can cost points. The claude-md-improver skill, part of the CLAUDE.md Management plugin in anthropics/claude-plugins-official, has a Conciseness criterion worth 15 points. The full score goes to dense, valuable content: no filler or obvious information, each line adding value, and no redundancy with code comments. Repeating your comments works directly against that last condition.

Content that is mostly concise with some padding gets 10 points. Content that is verbose in places gets 5. A file that is mostly filler, or that restates obvious code, gets 0.